December 19, 2025 was the date of a model deprecation announcement on Claude Platform, two months ahead of that model's retirement from the Claude API on February 19, 2026. The recommended replacement at retirement was Claude Haiku 4.5, though Amazon Bedrock and Google Cloud still offered the older model then. The model deprecated in that December announcement was Claude Haiku 3.5.